Three claimed differentiators, a primary tagline and a self-description are what a sales team writes down to record how a rival presents itself. The differentiators are the top 3 that the competitor itself claims. On the one-page competitive battlecard laid out by the competitive-brief skill in Anthropic's marketing plugin, this material goes under the heading "Their Pitch," which comes after the Quick Overview.